The developer of a podcast-hosting service notices that their authentication library can merge logins automatically whenever two share an email address. Turning that on would save writing code for hosts who log in with their Claude account.

With Sign in with Claude (beta), neither a library's email-based linking nor an upsert (insert-or-update) on the address is allowed unless it follows every account-linking rule:

- Look up by the ID token's `sub` claim first.
- For a new `sub`, compare addresses exactly: lowercase only A to Z and keep dots and `+` suffixes.
- If no account matches, present the privacy policy and terms, then create one.
- If one matches and `email_verified` is `true`, use it.
- If one matches and `email_verified` is absent, make the host log in to that account once, even if the browser already is, and don't link a different account.

A library that misses any rule must not do the linking.